**I'm sizing a migration that uploads plugins, promotes versions, and deletes old ones. Do those operations each have their own allowance?**

No, they draw on one budget. The Claude Enterprise Plugins API allows 60 write requests per minute per organization, and all of these count as writes:

- Creating a plugin or a version
- Changing the served version (a promotion or a rollback)
- Deleting
- Setting or removing an installation setting
- Updating a marketplace

A minute with 20 uploads, 20 promotions, and 20 deletions uses the whole allowance. Requests over the limit return `429 Too Many Requests` with a `retry-after` header that gives the number of seconds to wait.